**Making real Claude API requests hit a cache written at startup (Python)**

For a user's request to reuse a system prompt cached earlier, the earlier request and the real one should share the model and the system blocks. A Python application does this with one constant marked by `cache_control`, the field that sets a cache breakpoint. In the code below the two functions differ only in `max_tokens` and the user message. The zero-token call, `prewarm_cache()`, is the pre-warm request.

```python
client = anthropic.Anthropic()

SYSTEM_PROMPT = [
    {
        "type": "text",
        "text": "...long system prompt",
        "cache_control": {"type": "ephemeral"},
    }
]


def prewarm_cache() -> None:
    client.messages.create(
        model="claude-opus-5-6",
        max_tokens=0,
        system=SYSTEM_PROMPT,
        messages=[{"role": "user", "content": "warmup"}],
    )


def respond(user_message: str) -> anthropic.types.Message:
    return client.messages.create(
        model="claude-opus-5-6",
        max_tokens=1024,
        system=SYSTEM_PROMPT,
        messages=[{"role": "user", "content": user_message}],
    )


prewarm_cache()
response = respond("How do I implement a binary search tree?")
```